Zero data retention is compatible with having one Claude model advise another during generation, subject to one limit. Restrictions apply to Covered Models such as Claude Opus 5.6, which require 30-day retention unless the organization qualifies to use them with zero data retention. The eligible feature is Claude Platform's advisor tool, a beta offered on select models only.